**Design note: why the Compose terminal needs a clean environment**

The Docker Compose stack for self-hosted Claude Managed Agents, a development setup, is operated from two terminals. One runs `docker compose`. The other runs the `ant` CLI and exports `ANTHROPIC_BASE_URL=http://127.0.0.1:8400` along with an `ANTHROPIC_API_KEY` that holds the server API key. The server needs a different credential, the Claude API key stored as `ANTHROPIC_API_KEY` in `.env`. Shell variables reach the server through Compose, so mixing the terminals produces two recognizable faults.

The first comes from the base URL. Start the stack from the `ant` terminal and the server sends its requests to itself rather than to the Claude API. The readiness check then remains `degraded`, or each turn fails. Running `docker compose up -d` once more, from the terminal without that variable, repairs it.

The second comes from the key. A readiness answer of `not_ready` lists checks, and the one to find has the state `failed`. If it is `upstream`, the Claude API refused the Claude API key. Fixing the value in `.env` is the remedy, but a shell that also defines `ANTHROPIC_API_KEY` takes precedence over the file. The corrected key would be ignored, so clear the variable before restarting:

```bash
unset ANTHROPIC_API_KEY
docker compose up -d
```

Not every `degraded` state traces back to the shell. When the stack was started without that base URL set and turns still fail, read what the server logged with `docker compose logs -f cma-server`.